Claude Code, Cowork, MCP (the Model Context Protocol), skills, and subagents together form the ecosystem that one engineering leader called "the differentiator" for Claude. The remark credited this set of five surrounding elements and was one executive's assessment, quoted in Anthropic's customer case study. The speaker was Kris Efland, VP of Engineering at the voice AI company Deepgram.